# Checklist for a batched Claude request that fails validation

A validation error on a request that works fine as a normal Claude Messages call often comes from a setting that batches refuse. Check whether the request streams (`stream: true`), turns on Fast mode (`speed`), configures server-side fallback (`fallbacks`), or sets the beta `server_timeout_minutes`. Look also for Async tools, which appear as the `wait_20261101` tool or as a `status` field on a `tool_result` block. Finally, confirm that `max_tokens` is not `0`. Any one of these is enough for the Message Batches API to return the error.